**Constructing `Vertex\Client` and `GoogleCloud\Client`**

`Anthropic\Vertex\Client`, the Anthropic PHP SDK class for Claude Models on Google Cloud (Google managed), is created through the static method `::fromEnvironment()`. `Anthropic\GoogleCloud\Client`, which serves the Anthropic managed offering, is created with `new` instead. The latter is in beta and also requires `google/auth` as a soft dependency.

```php
$googleManaged = Anthropic\Vertex\Client::fromEnvironment();

// beta; needs google/auth
$anthropicManaged = new Anthropic\GoogleCloud\Client(workspaceId: $workspaceId);
```